A chief medical officer preparing a proposal for AI investment finds that her draft talks only about hours saved, and she suspects the case is incomplete. Anthropic's Enterprise AI Transformation Guide for Life Sciences makes a broader argument she can draw on. It states that "The deeper change goes beyond efficiency." According to Anthropic, AI-first life sciences organizations bring therapies to patients faster and catch safety signals earlier. They also draw out insight buried in decades of clinical and real-world data. The guide adds a change in how people spend their time: such organizations free every scientist to focus on discovery and every regulatory team to build stronger submissions. She can restructure her proposal around these outcomes for patients, safety, data and staff, attributing them to Anthropic's guide as its argument about what AI-first organizations achieve.